**Q: The Claude Skills Cookbook notebooks just work for me, and I never set any beta headers. What are they doing, and how would I write it in my own script?**

The notebooks in Anthropic's Claude Skills Cookbook (anthropics/claude-cookbooks) handle the required beta headers automatically. Behind the scenes, the pattern is to pass them when constructing the Python client, through `default_headers`:

```python
from anthropic import Anthropic

client = Anthropic(
    api_key="your-api-key",
    default_headers={
        "anthropic-beta": "code-execution-2025-08-25,files-api-2025-04-14,skills-2025-10-02"
    }
)
```

All three values go into a single `anthropic-beta` entry as one comma-separated string. In order, they enable code execution for Skills, allow downloading of generated files, and enable the Skills feature. Replace `your-api-key` with your own Anthropic API key.